Tomás moved his ticket-sorting agent from Sonnet 5.5 to Haiku 5.5 after reading that Haiku writes more than twice as many tokens per second. To his surprise, tickets took longer to finish.

On the Claude API, faster token output doesn't always mean a faster task, because a smaller model may write more tokens to do the same work. The Claude Cookbook's latency eval (November 2, 2026) showed this at medium effort, the setting for how thorough the model is. Haiku 5.5 wrote 2,492 output tokens per task, against 870 for Sonnet 5.5 and 856 for Opus 5.5. Writing those tokens added 4.3s to the average Haiku 5.5 task and 3.7s to the average Sonnet 5.5 task, even though Haiku ran at 581 tokens a second and Sonnet at 236.

Tomás should record output tokens per task alongside total seconds for each model, then choose on task time.